The estate-and-tax-brief skill in Anthropic's Claude for Financial Advisors plugin keeps two kinds of issue apart in its brief. Per-document insights are internal to a single estate document and belong to Step 2, which reads the estate plan; an unsigned document is one example. Cross-system titling and beneficiary mismatches are the skill's own job and belong to the Step 5 comparison; an account titled against what the plan intends falls here.